**Q: The Zoom WebSocket events for screen share start and stop have identical payloads, yes?**

Not in the samples from the partner-built Zoom plugin for Claude. Its WebSockets event reference lists `meeting.sharing_started`, triggered when screen sharing begins, and `meeting.sharing_ended`, triggered when screen sharing ends. Both samples include a `participant` object with `id` and `user_name` inside `payload.object`. Only `meeting.sharing_started` adds `sharing_details`, which has `content` and `date_time`:

```json
"participant": {
  "id": "participant123",
  "user_name": "John Doe"
},
"sharing_details": {
  "content": "screen",
  "date_time": "2024-01-25T10:15:00Z"
}
```

The `meeting.sharing_ended` sample stops at `participant`, so a handler shared by the two events should not assume that `sharing_details` is present.